SSE, short for Server-Sent Events, is what a raw HTTP client receives when it streams from the Claude API without an SDK. Every event is made of an `event:` line, which names the event type, and a `data:` line, which holds JSON. The JSON's `type` field repeats the name from the `event:` line, as these two events show:

```
event: content_block_stop
data: {"type":"content_block_stop","index":0}

event: message_stop
data: {"type":"message_stop"}
```